Each time Oskar edits the prompt behind his company's Claude-powered email sorter, he reads five outputs by eye and decides whether things feel better. He is a product manager, he knows the method is shaky, and he wants a brief introduction to evaluating results properly.

Claude Academy has a Claude Platform course for this subject: Introduction to evals, where "evals" is short for evaluations. With 4 lessons and 1 quiz, it has the fewest lessons of any course shown on the Claude Platform page, which suits someone who wants a first look at the topic. Oskar can open academy.claude.com/products/platform, go to the "Learn more" section, and select Introduction to evals from the list.